Granting access to one folder and no more is the advice for anyone forecasting a trial's chance of success in Claude Science. The reason is that the work is done by agents that author and execute code on the user's machine, and the reach of that code is bounded by the Claude Science sandbox together with whichever folders have been granted. "Grant your run folder only" is how the README of the clinical-trial-forecast skill, part of the anthropics/life-sciences repository on GitHub, puts it.